**Briefing: Results Reported in Anthropic's Quillit Case Study**

**Subject.** Quillit, a Civicom product that uses Claude to support qualitative market researchers.

**Report writing time.** Anthropic's case study says that Quillit with Claude cut report writing time for clients by up to 80%. One passage gives the figure as over 80%. Time savings are described there as the most dramatic benefit of the integration.

**Citation accuracy.** Quillit generates citations, which are references back to interview transcripts and video recordings. Product Manager Jason Deniega gave the before-and-after figures: "Before using Claude 3.5 Sonnet, our accuracy rating for citations was around 60-70%. After that, it was between 89-98%. This level of precision is crucial for our clients' confidence in the insights they receive."

**Data volume.** A context window is the amount of material a model can take in at once. The case study credits Claude's expanded context window with letting Quillit process more interview data simultaneously, and it does not tie this point to a specific model version.

**Delivery speed.** Quillit implemented its minimum viable product (MVP) in 3 months and adds new features every 1-2 months, according to the case study.

**Implementation experience.** The case study calls the implementation process straightforward. Deniega, who named accuracy and peace of mind around data concerns as top priorities for Quillit's clients, said: "We're very satisfied with Claude's performance and the support from our Anthropic account manager."